The Ship Your First Managed Agent workshop in Anthropic's anthropics/cwc-workshops repository runs in four parts on Claude Managed Agents. Part 1 builds one agent with a runbook skill and custom tools, which finds the root cause of one on-call page. Part 2 adds multiagent work: an incident commander and an investigator per page, in three parallel threads. Part 3 adds memory stores for team history and the agent's own notebook. Part 4 adds file output, a postmortem PDF offered through a download button in the dashboard.